**Q: A feedback loop and a verifier subagent are just two names for the same thing in Claude Code, aren't they?**

They are different, and Anthropic's AI-native SDLC playbook (August 21, 2026) warns against confusing them. The feedback loop is the session's way of checking its own work with tests, a build or a screenshot, and it runs throughout the task as many times as the work requires. The verifier subagent is one way to package the final check. It runs once the session believes the work is done, and it does so in a fresh context window. The playbook's reason for the fresh context is that the verdict is then not colored by the assumptions that produced the code.